Students who want to learn can learn even more, and faster, with AI, and they are the ones teaching should be aimed at rather than those inclined to cheat. Behind this position lay the observation that cheating is as old as education itself. It was the view of Jeff Rubin, Syracuse University's Chief Digital Officer, who gave it when Anthropic asked him how he addresses worries about AI and cheating at a university that gave Claude to its students, faculty and staff.